**Seeing the research happen next to the answer**

While a research agent works, a reader may want to see both the text as it forms and the tools being called to produce it. One runnable sample for Claude Managed Agents (beta) presents both in a browser: the reply streams in, and a live feed shows the tool calls. To study it, open `managed-agents/chat-sdk` in the `anthropics/claude-quickstarts` GitHub repository, known as the Chat SDK quickstart.